**Q: A teammate told me MCP's client credentials proposal bans client secrets and forces JWTs. Our existing setup uses secrets. Are we out of luck?**

Your teammate has overstated it. SEP-1046, the Model Context Protocol (MCP) proposal created on 2025-07-23, allowed client secrets sent via HTTP Basic authentication as one of its two options for the OAuth client credentials flow. The reason it gave was maximum compatibility with existing systems like yours. The mix-up probably comes from the ranking: JWT Assertions as per RFC 7523 are the RECOMMENDED option, while client secrets are merely allowed. Recommended did not mean exclusive. Since SEP-1046 is preserved as a historical record, check the current MCP specification and its changelog for today's authoritative requirements.